Using `packages` in a Claude Managed Agents environment depends on one flag whenever the network policy is `limited`, the deny-by-default option. `allow_package_managers` has to be `true`, and since its default is `false`, it needs to be written out:

```json
{
  "networking": {
    "type": "limited",
    "allow_package_managers": true
  }
}
```

Without the flag, the request fails with a 400. Adding the registry's hostname to `allowed_hosts` is no substitute, and the request is rejected all the same.